**What can a non-admin do in risk detection?**

*I have the `developer` role on our self-hosted Claude Managed Agents server. I can start a check, but I can't pick agents or see the cost. Is my account broken?*

Your account is behaving as designed. Risk detection, which reviews agent sessions and flags risky ones, lets `developer` and `user` run a check, just as `admin` can. Four actions are reserved for `admin`:

- turning risk detection on or off
- selecting the agents
- seeing what a check cost
- dismissing a session

Having `developer` gives you no more access to these than `user` does. If an agent is missing from the selection or a flagged session should be dismissed, ask someone with the `admin` role.